**Q: Left my laptop off for a week. Now a row in Claude Code's agent view says `ended while the background service was off`. What does that mean, and is it safe to hit Enter?**

That label arrived in Claude Code v2.1.248. It marks a background session that wasn't waiting on your input and was found dead more than 48 hours after its last activity, as happens when the machine is off for days. Agent view (`claude agents`, research preview) shows such a session as stopped, and pressing `Enter` on the row asks before resuming its saved conversation.

Before v2.1.248, such a session reappeared as a fresh failure sorted to the top of the list, and a single `Enter` pulled the old conversation into the foreground.